Driving instructors use a scheduling app that has Claude do two different things with Word files: produce brand-new lesson handouts and adjust existing ones. The developer's notes blend both jobs into the same paragraphs and need untangling.

Anthropic's DOCX Processing example for Agent Skills offers a model. A Skill's `SKILL.md` is the overview that Claude reads when the Skill becomes relevant, and this one is divided by task:

```markdown
# DOCX Processing

## Creating documents

Use docx-js for new documents. See [DOCX-JS.md](DOCX-JS.md).

## Editing documents

For simple edits, modify the XML directly.

**For tracked changes**: See [REDLINING.md](REDLINING.md)
**For OOXML details**: See [OOXML.md](OOXML.md)
```

A new handout falls under "Creating documents", which uses docx-js and links `DOCX-JS.md`. A small change falls under "Editing documents", where the XML is modified directly. Advanced editing needs have separate linked files, which Claude reads only when the user needs those features.